While adding Claude to a Slack channel for a data pipeline team, a platform engineer gets a `404`. She assumes the channel is missing and spends time rechecking Slack IDs, but the response says something else:

```text
settings.environment_id: names no environment the organization can use
```

In the Claude Tag API (beta, Claude Enterprise organizations only), this message on a setup request comes with the code `slack_channel_set_up_environment_not_found` in `error.details.error_code`. The thing the API couldn't find is the environment named in the settings. The first step of setup succeeded, so the channel stays set up, with nothing stored.

Her fix is to correct `settings.environment_id` so that it names an environment the organization can use. After that, she either changes the channel's settings, taking the ID from `error.details.slack_channel_id`, or sends the setup request again.